When diagnostics are over, an app using the Zoom Probe SDK stops them, releases the media stream and cleans up. Stopping is done with either of these calls, where the `?` marks `stream` as optional:

```text
stopToDiagnose()
stopToDiagnoseVideo(stream?)
```

The remaining two calls are:

```text
releaseMediaStream(stream)
cleanup()
```

The probe-sdk skill in the partner-built Zoom plugin for Claude names this final lifecycle step "Tear-down and cleanup".